**An action skipped because the conversation outgrew the classifier**

Once a Claude Code conversation exceeds what auto mode's classifier can handle, an action can be left both unchecked and unexecuted. Claude Code attempts to compact, or shorten, the conversation ahead of the next request. Claude may then reissue the action if it is still needed, and it gets a normal review. A successful compaction leaves you with no step to take. The denial for this case says the tool `was not reviewed and did not run`.